**`240.0.0.0/4` is allowed for a gateway; other special ranges aren't**

Some large networks use `240.0.0.0/4` as internal unicast space, and Claude Code lets an administrator declare blocks inside it for a self-hosted Claude apps gateway. Other special ranges fail validation: multicast `224.0.0.0/4`, reserved `0.0.0.0/8` and `192.88.99.0/24`, documentation ranges `192.0.2.0/24`, `198.51.100.0/24`, and `203.0.113.0/24`, plus `198.18.0.0/15` and `192.0.0.0/24`, used locally by VPN and NAT64 clients. Any overlap with these is rejected in the managed setting `gatewayInternalNetworks`, supported from v2.1.268.